A Claude paid plan adds enhanced features to the experience of chatting with Claude on the web, desktop, and mobile. Two examples are more usage and priority access during high-traffic periods. These enhancements come with the subscription and concern chat. The Claude API, which developers reach through the Claude Console, is a separately billed offering.